**Q: On Amazon Bedrock I set `CLAUDE_STREAM_IDLE_TIMEOUT_MS=300000` to cut replies at five minutes, but Claude Code keeps waiting. I'm also seeing `ping` events in my partial messages. Related?**

Both come from Claude Code 2.1.359 (January 5, 2027), and both involve keep-alive pings. On Amazon Bedrock, that release changed the timeout so that cutting a reply at 5 minutes while it is still receiving keep-alive pings takes a second variable as well:

```
export CLAUDE_STREAM_IDLE_TIMEOUT_MS=300000
export CLAUDE_ENABLE_BYTE_WATCHDOG=0
```

The same release made `--include-partial-messages` on Amazon Bedrock include `ping` keep-alive events in its output. Those events are safe to ignore, so your parser can skip them.